**Q: Where's the `CreateCredential` permission? I want my onboarding script to add credentials to a vault on Claude Platform on AWS.**

Credential routes don't have actions of their own; they reuse the AWS IAM actions of the Claude Managed Agents vault that contains them. Your script needs `aws-external-anthropic:UpdateVault`, which authorizes all credential writes:

- Create: `POST /v1/vaults/{id}/credentials`
- Update: `POST /v1/vaults/{id}/credentials/{id}`
- Archive: `POST /v1/vaults/{id}/credentials/{id}/archive`
- Delete: `DELETE /v1/vaults/{id}/credentials/{id}`

Note that a script allowed to add credentials can also archive and delete them. If it should check what exists first, add `GetVault`, which covers `GET /v1/vaults/{id}/credentials` and `GET /v1/vaults/{id}/credentials/{id}`. Read access never exposes credential secrets.